The **SSO sign-in at** column on the **Domains** page is where a Claude parent organization routes a domain through several identity providers. Select the pencil icon in that column, select each identity provider the domain should sign in through, clear any it should stop using, and select "Save". Afterward, map the identity provider's groups to roles in each child organization's admin settings, under **User provisioning**. This configuration is known as split domains and is in beta for parent organizations enrolled in centralized management, on Enterprise plans and Claude Platform.